**Missing `rbac_group_ids` on accepted invites**

*Some of my `org_user_invite_accepted` rows from the Claude Compliance API have no `rbac_group_ids`. Bug?*

That is expected in two cases. The field is absent on rows written before group membership was recorded on this activity, and it is absent when the invite carried no groups at all. A missing value therefore doesn't tell you by itself which case applies.

When present, `rbac_group_ids` lists the IDs of the RBAC groups that the user was added to on accepting the organization invite, as confirmed by the group service. The same activity in `GET /v1/compliance/activities` also has `invite_id`, the tagged ID of the invite that was accepted. Both fields are optional and may be null.